**I'm building a multiagent setup in Claude Managed Agents. Can the coordinator be pinned to "us" while the agents in its roster use "global" or have no pin?**

Neither mix is allowed, because multiagent rosters must be geo-uniform. The pin in question is `inference_geo`, the field inside an agent's `model` object that selects the geography serving its model requests. The coordinator's pin and every roster member's pin must all be the same value, or all be unset.

Since the field accepts `"us"` or `"global"`, three arrangements satisfy the rule: everyone on `"us"`, everyone on `"global"`, or nobody pinned. A coordinator with `{"id": "claude-opus-5-6", "inference_geo": "us"}` needs `"inference_geo": "us"` in every member's `model` object too. Even one unpinned member breaks the uniformity requirement.